**Q: I'm new to Managed Agents. Besides the reply text, what does the road trip planner do with all the other events on the stream?**

It reads them as status signals for the UI. In the road trip planner quickstart, the start of thinking drives the activity line, and the `span.model_request_*` events drive the working state and the token stats. When the planner sends its draft to the second agent, named Plan reviewer, the `agent.thread_message_sent` event switches the activity line to "waiting on Plan reviewer..." and it stays that way until the reply lands. Errors matter too: `session.error` lets the page tell a retry that is still in progress from a turn that has died.